Running a small bicycle repair shop leaves Annika with a to-do list that she rarely updates: parts to order, customers to call back, jobs long finished but never ticked off. The list lives in her Titan business email account, and she asks whether Claude can keep it current. The Titan Email plugin connects Claude to that account through Titan MCP, and its Claude marketplace listing says that Claude can read tasks as well as create and complete them. Four task tools are named. Changes go through `createTask` and `completeTask`, while `getTaskList` and `getCompletedTasks` are on the reading side. In Claude's connector settings, Annika can set each of the four to Always allow, Needs approval, or Blocked. Availability depends on her Titan plan, which varies by provider.